One tool appears in the Claude marketplace listing for a plugin that searches self-catering holiday homes in Europe from within a Claude conversation. The tool is called `search-properties`, no other tool is listed beside it, and the plugin it belongs to is Novasol.